An analyst at a news-digest company narrows her Claude spending report to ordinary message calls and gets a pleasingly low figure. She is ready to present it as the cost of the digest.

One check comes first. She used `products[]=messages_api` on the Usage and Cost Analytics API, and a `products[]` filter keeps only rows attributed to the listed products. Rows with no product are left out. So is traffic attributed to a different product, such as `message_batches_api` or `managed_agents_api`.

She runs the same read of `GET /v1/organizations/analytics/cost` again over the same range, this time without the filter, and compares the two totals. The gap is what the filter excluded, and some of it could belong to the digest. The same comparison applies to filtered token counts from `GET /v1/organizations/analytics/usage`.